What separates a managed agent from a chat? One answer is that its tenth run can be smarter than its first, thanks to a memory store, and that it grades its own work to decide when to stop, thanks to Outcomes. That self-grading stop condition doubles as a safety rail and a quality loop. The argument comes from the launch-your-agent skill's design notes in cma-primitives.md, which name Outcomes and Memory as the payoff of Claude Managed Agents and rate the memory store a strong candidate for headline differentiator.